**`ConfigChange` hooks and managed policy**

`ConfigChange` hooks in Claude Code can log edits to local settings files, including `managed-settings.json`. Their coverage has limits. Claude Code doesn't run them when server-managed settings (configuration delivered from Anthropic's servers) arrive or refresh, and it doesn't run them when an MDM profile or registry policy changes. A hook also can't block a `policy_settings` change.